`claude-sonnet-5-6` placed in the advisor tool definition makes Claude Sonnet 5.6 the advisor, the model that gives guidance in this beta Claude API feature. Nine executors (the models that carry out the task) support it: Claude Sonnet 5.6, 5.5, 5 and 4.6; Claude Opus 4.8, 4.7 and 4.6; and Claude Haiku 5.5 and 4.5. Claude Opus 5, Opus 5.5 and Opus 5.6 executors do not accept it, nor do the listed Fable and Mythos executors. Those executors accept no other Sonnet model as advisor either.